Non-streaming request validation in the Anthropic SDK confirms that a Messages API call to Claude is not expected to exceed a 10-minute timeout. It covers non-streaming requests. For a long generation where the individual stream events are of no interest, the SDK can consume a stream on your behalf and hand back the complete `Message` object. That object is identical to the one a non-streaming call would have returned.